With a very large Google Drive, a limited first pass lets you see how files get sorted before the entire Drive is involved. Pick a slice such as last year's files, Downloads alone, or any one folder, look at the result, and widen the scope from there. This is the suggested way to begin organizing a big Drive with Claude in Chrome, the Claude browser extension.